**Q: What scopes does an admin key need for listing and answering Safety Cases?**

Two scopes cover it on Claude Platform, and both are assigned automatically to a Console Admin API key that has access to the Safety Cases API, which is in beta as part of the Compliance API:

| Scope | Permits |
| --- | --- |
| `read:compliance_review_cases` | Listing and reading Safety Cases and Safety Notices |
| `write:compliance_review_cases` | Responding to a Safety Case |

You don't request or select either scope. An organization admin creates the Console Admin API key while the API is available to the organization, and the key comes with both. A single key can therefore read the cases Anthropic sends and also submit your team's response.